**Q: Claude Managed Agents graded runs: possible verdicts, and where do I read them?**

An outcome, the graded task set with `user.define_outcome`, reports one of five values in `span.outcome_evaluation_end.result`:

- `satisfied` means the session goes idle.
- `needs_revision` starts a new cycle.
- `max_iterations_reached` gives one final acknowledgment turn with no further evaluation, then the session goes idle.
- `failed` means the rubric is fundamentally mismatched, and the session goes idle.
- `interrupted` is the fifth value.

There are two ways to check status. A streaming client watches for the `span.outcome_evaluation_end` event. A polling client calls `GET /v1/sessions/:id` and reads `outcome_evaluations[].result`.